**My skill has another skill inside it, with its own `SKILL.md`. The user already approved the outer one, so does the inner one switch on when the model reads it?**

It doesn't. Under the MCP Skills extension (`io.modelcontextprotocol/skills`), hosts MUST obtain fresh user consent before activating a nested skill. The approval given to the outer skill isn't consent to activate the inner one.

Reading and activating are separate things here. The host can read the nested skill's `SKILL.md` as supporting content, like any other supporting file, and that read activates neither the nested skill nor its frontmatter. To have the inner skill take effect as a skill, the host has to ask the user and get consent first.